**Planning one MCP tunnel per team in Claude Enterprise**

*We have twelve teams and I'd like to give each its own tunnel. We also have two left over from the research preview. Will that fit?*

It won't. A Claude Enterprise organization can have 10 MCP tunnels at most. The count covers every tunnel that isn't archived, and each research preview tunnel in claude.ai is included. Your two leftovers therefore take two places and leave room for eight more, unless they are archived. Even with all ten places free, twelve tunnels exceed the maximum, so some teams would have to share. A single tunnel supports up to 100 routes. When the organization is at the maximum, claude.ai shows "Limit of 10 tunnels reached".